How recent is the knowledge of Claude Opus 4.5? Two dates answer the question. Its training data runs through August 2025, which is the training data cutoff. The point up to which the model's knowledge is most extensive and dependable comes earlier, in May 2025, and that earlier date is what Anthropic calls the reliable knowledge cutoff for Claude Opus 4.5.